Messages API code that rewrites earlier turns may run without errors on an older model and begin failing once it targets Claude Sonnet 5.6. Past success proves little: Claude Sonnet 5.5 and Haiku 5.5 might let the same request through, while Claude Sonnet 5, Sonnet 4.6, Sonnet 4.5, Sonnet 4 and Haiku 4.5 never test for such edits. Claude Sonnet 5.6 confirms that everything before a returned thinking block is unchanged, a test known as the prefix check.